**We already send all our Claude traffic through the Messages API. Can we stay on it and still cut the wait before a big tool argument starts arriving?**

Yes, you're on the right API. The Messages API is the one listed as supporting fine-grained tool streaming, and its status there is Available for all models. This feature skips the server's buffering and JSON validation of tool input, which shortens the time to the first fragment of a large parameter such as a document or a block of code.

Add `eager_input_streaming` with the value `true` to each user-defined tool that needs it, and enable streaming on the request. Fragments come through the same streaming events as standard tool use. Since nothing is validated first, accumulate them and guard the parse against invalid or incomplete JSON.